**I administer Claude for our company on an Enterprise plan. I thought Bypass permissions mode in Claude Desktop was only for individual subscribers, so do I need to do anything to block it?**

You do, because Bypass permissions can appear in the Code tab on Team and Enterprise plans too. It is the Desktop counterpart of the Claude Code CLI's `--dangerously-skip-permissions` flag. To keep it off on those two plans, set `permissions.disableBypassPermissionsMode` to `"disable"` in managed settings.

Pro, Max, and Ultra plans work differently. There the user turns the mode on with a Settings toggle, "Allow bypass permissions mode", found in **Settings > Code** or **Settings > Claude Code**.